**Q: How do I make sure the coordinates Claude gives my crop tool line up with my copy of the image?**

The Claude Cookbook zoom-tool pattern uses three steps. First, pre-resize the image you send with `resized_size()`, the reference implementation from Anthropic's public docs, so that the pixel coordinates Claude emits map 1:1 onto the image you hold. Second, state the image's dimensions and the top-left origin in your prompt. Third, define the tool to take absolute pixel coordinates, `x1`, `y1`, `x2` and `y2`, in the image as Claude sees it.

The recipe's Python prompt includes a label and a convention line, where `i` is the image's index and `view` is the resized copy:

```python
f"Image {i} ({view.width}x{view.height} pixels):"
"Coordinates are absolute pixels with the origin at the top-left corner. "
```

The resized copy's size defines the coordinate space, while the full-resolution original is kept for cropping.